The discover-brand skill of the Brand Voice plugin delegates the search for brand materials to the discover-brand agent. It tells Claude to launch that agent via the Task tool and to provide four inputs: the company name (from settings or user input), the enabled platforms, the search depth, and any known URLs or locations to check first.